Tying a customer's KMS key to that customer happens at creation time in the Claude API. You send the ID of the customer's user profile, such as `uprof_01SDCCSbTxrXDpWc1phhtcfK`, to `POST /v1/organizations/external_keys` (Create External Key), and the returned key object carries the identical ID. Only a Workspace sharing that profile can then use the key. A profile can't be added to a key afterwards or swapped, and a missing or inactive profile returns `user_profile_not_found` with HTTP 400. The field for this, in both request and response, is `user_profile_id`.